**`/employment-legal:matter-workspace none`**

The `none` subcommand belongs to the matter-workspace skill of the employment-legal plugin in Anthropic's claude-for-legal repository. It takes no slug. Its job is to detach from whichever matter (client engagement) is active so that work happens at practice level only. Claude is told to set the `Active matter:` line in the practice-level CLAUDE.md to the value below and to confirm with the user.

```
none — practice-level context only
```